Before recommending a hotel search add-on to colleagues who travel to trade shows, Tomasz, an office manager at a furniture importer, wants to know exactly which operations it gives Claude. A one-line description doesn't tell him whether it handles only single hotels or whole destinations too.

The Super.com integration for Claude, which finds hotel deals on Super.com from inside Claude, provides four tools:

- `get_rates_for_hotel`
- `get_lowest_price_for_hotel`
- `get_rates_for_city`
- `get_experiences_for_city`

The names divide evenly: two end in `_for_hotel` and two in `_for_city`. That split lines up with the two uses that the Super.com listing in the Claude marketplace describes, asking for the cheapest room at a specific hotel and comparing prices across an entire city. Tomasz can tell his colleagues that both kinds of search are covered, and he can give them the four tool names as the complete list shown on the listing.